**Q: I'm putting together retrieval for a Claude app, and I embed both my knowledge base passages and the questions people type. Is there some way to tell the embedding call which kind of text it's getting?**

Yes, that is the purpose of the `input_type` parameter. According to the evaluation in the Claude Cookbook's Retrieval Augmented Generation (RAG) guide, published July 2, 2024, this embedding parameter specifies whether the input text is a query or a document. Its possible values are `"query"` and `"document"`.

For your app, a question typed by a user is the `"query"` case, and a knowledge base passage is the `"document"` case. The guide itself builds its RAG system with an in-memory vector database and embeddings from Voyage AI, generated through the `voyageai` library.